**Q: Passing `model` as a string works when I create an agent in Claude Managed Agents, but where do settings like effort go? I can't see a top-level field.**

They go inside `model` itself. In Claude Managed Agents (beta), the required `model` field takes two forms. The short form is a model ID string:

```json
"claude-opus-5-6"
```

The longer form is an object, in which `id` names the model and the other keys sit alongside it:

```json
{"id": "claude-opus-5-6", "speed": "standard", "effort": "high", "inference_geo": "global"}
```

Here `effort` sets the effort level, `speed` selects the speed setting, and `inference_geo` pins the inference geography. A string is enough when you only want to choose a model. Switch to the object form once you want to set any of those three options on the agent.